**If I use the Messages API, what am I responsible for myself?**

*I've shipped plenty of backend services and like owning the control flow. What does Claude's Messages API leave to me?*

The Messages API is direct access to Claude models, and it suits single-turn responses and cases where you want low-level control. Three jobs stay on your side. You write the tool loop that drives tool use. You manage the conversation history, so state is yours to keep. You also bring your own sandbox if your agent needs one. Since you want to own the flow, that division should suit you. The alternative on Claude Platform is Claude Managed Agents, where Anthropic runs the tool loop and sessions keep history and files.